Sending JSON to a Claude API path and getting JSON back as a `Value` works in the beta Anthropic Rust SDK even when no SDK method covers that path. Build the body with `json!`, annotate the result as `Value`, and use the client directly:

```rust
let body = json!({ "name": "my-widget" });
let widget: Value = client.post("/v1/widgets").json_body(&body).await?;
```

The two calls that do the work are `client.post()`, one of the client's HTTP methods alongside `get()` and others, and `json_body()`, which supplies the request body.